Taking 2 days to think before acting is the crisis protocol a researcher follows when a major setback hits. It sits alongside three other practices: reviewing each week what went wrong and what was learned, updating the family of possible projects in a monthly ensemble review, and documenting skills gained through adversity as growth tracking. The four are called Resilience Rituals and close the Adversity Playbook of the Adversity Response Planning skill in Anthropic's Bio-Research plugin.